When a window reload interrupts a turn, that turn continues in the mode the user sent it in; earlier it went on in Manual. MCP (Model Context Protocol) servers that ask the user to open a link, a sign-in page for example, are now supported. Usage bars give their warnings at the percentages that claude.ai uses. All three changes shipped in version 2.1.346 of Claude Code for VS Code.